**What happens to Fable 5.2's thinking when we fall back to Opus 5.5 or Fable 5.1?**

It goes unused for that request. No model released earlier than Claude Fable 5.2 and Claude Mythos 5.2 reads their `thinking` blocks. Moving from either one to an earlier model, whether Claude Fable 5.1, Claude Opus 5.5 or a refusal-fallback model, makes the Claude API drop those blocks with reason `model_binding_mismatch`. The call still returns 200 whether `prefix_mismatch_behavior` is `"error"` or `"drop_block"`, so the status code won't reveal the loss. Your `messages` array is not edited, and the blocks stay in your history.